**Matching a delegated task across two Managed Agents streams**

Code that reads both the primary stream and a child thread's stream in Claude Managed Agents (beta) will meet a delegated task under two event types. Direction is named relative to whichever thread's stream you are reading. From the child's side a message arrived, so its stream has `agent.thread_message_received`. From the primary thread's side the agent handed work out, and the event there names the recipient in `to_session_thread_id` and `to_agent_name` and holds the task in `content`. That primary-stream event is `agent.thread_message_sent`.